A quarterly tax estimate stated with no context is listed as a bad pattern, and the fix is to attach the assumptions behind it. The model wording, with an illustrative amount, reads: "Based on 22% federal bracket, sole proprietor structure, and no prior-year safe harbor data: **Q2 payment ≈ USD 6,500**. State taxes not included. QBI deduction not applied. Review with your accountant." Claude is told to present estimates this way by tax-season-organizer, a skill in Anthropic's small-business plugin.